Count the applies before you replace a protected Anthropic resource in Terraform: there are three. The first does nothing but turn protection off, the second performs the replacement, and the third turns protection back on for the replacement. A plain destroy stops after the second. In the Anthropic Terraform provider, the argument you toggle is `deletion_protection`:

```hcl
deletion_protection = false  # first apply, on its own
deletion_protection = true   # last apply, after a replacement
```